**Build order: assembling a Python tool runner script line by line**

A script for the tool runner, the beta feature of Anthropic's Python SDK that executes tools on Claude's behalf, has five parts. Write them in this order.

1. Import `Anthropic` and `beta_tool` from `anthropic`.
2. Create the client.
3. Put `@beta_tool` above every tool function.
4. Build the runner with a model, a token limit, the tools and the messages.
5. Iterate over the runner.

```python
from anthropic import Anthropic, beta_tool

client = Anthropic()


@beta_tool
def calculate_sum(a: int, b: int) -> str:
    """Add two numbers together.

    Args:
        a: First number
        b: Second number
    """
    return str(a + b)


runner = client.beta.messages.tool_runner(
    model="claude-opus-5-6",
    max_tokens=1024,
    tools=[calculate_sum],
    messages=[{"role": "user", "content": "I scored 212 and then 189. What's my total?"}],
)
for message in runner:
    print(message)
```

Part 3 deserves care, because the decorator generates the tool's JSON schema from the function arguments and the docstring with its `Args:` section. The sum also leaves the function as a string, not an integer. With the async client, this part changes: the tool becomes an `async def` function under `@beta_async_tool`.

In part 4, claude-opus-5-6 is one choice among many. The runner also supports claude-opus-5-5, claude-opus-5, claude-sonnet-5-6, claude-sonnet-5-5, claude-sonnet-5, claude-haiku-5-5, claude-fable-5-2, claude-fable-5-1, claude-fable-5, claude-mythos-5-2, claude-mythos-5-1, claude-mythos-5 and claude-mythos-preview, plus several Claude 4-generation models.